**Old sessions lose files minutes after a config change**

A sandbox has been stopped for 40 days when an operator of self-hosted Claude Managed Agents on Kubernetes applies a 30-day retention limit. Its `/workspace` volume is eligible at once and can be deleted within about 5 minutes, since time already spent stopped counts. Another volume past the limit might stay longer, because the dispatcher is permitted to delete it but can keep it. Archiving is the right step for a session whose files have to go. The setting behind both effects is `dispatcher.retentionDays` in `cma-values.yaml`.